# Briefing: collaboration and events in the Zoom Apps SDK reference

**What the document is.** The Zoom plugin for Claude, kept in the GitHub repository anthropics/knowledge-work-plugins, has a skill named zoom-apps-sdk. The file `references/apis.md` in that skill describes itself as a complete reference for all `@zoom/appssdk` methods, organized by category.

**Starting collaboration.** The Collaborate APIs category has a single entry, `startCollaborate(options)`. Its example sets the `shareScreen` option to `true`:

```javascript
await zoomSdk.startCollaborate({ shareScreen: true });
```

A similarly named method sits in another category. `shareApp()` is listed under Meeting Action APIs, and its example is called with no arguments:

```javascript
await zoomSdk.shareApp();
```

**Listening for events.** To react to an SDK event, an app attaches a handler, which is a function tied to an event name. The reference illustrates this with the `onMeeting` event:

```javascript
zoomSdk.addEventListener('onMeeting', (event) => { ... });
zoomSdk.removeEventListener('onMeeting', handler);
```

The first line registers the listener and the second removes one. Each call has the same two arguments, an event name and a handler function. The registration example writes the handler inline as an arrow function that receives `event`, while the removal example refers to it by the name `handler`. Neither listener call is written with `await`, unlike `startCollaborate`.

**A condition that applies to the SDK.** `config(options)`, which initializes the SDK and declares capabilities, must be called first.

**Where to read further.** The skill's `events.md` holds the complete event reference. The API reference also links to the SDK reference at https://appssdk.zoom.us/ and to the capabilities list at https://developers.zoom.us/docs/zoom-apps/.